Sofia, a junior developer, has worked through most of a retrieval notebook, but the last evaluation step fails because she never set up credentials for a second vendor. She is following the Claude Cookbook guide "Enhancing RAG with contextual retrieval" (September 13, 2024), whose reranking step relies on Cohere.

Reranking rescores retrieved chunks with a specialized model, in this case Cohere's `rerank-english-v3.0`. The function that evaluates it, `evaluate_db_rerank`, imports the Python `cohere` package and creates its client from an environment variable:

```python
import os
import cohere

co = cohere.Client(os.getenv("COHERE_API_KEY"))
```

Sofia therefore needs the `cohere` package available in her Python environment and a Cohere API key stored in the environment variable `COHERE_API_KEY`. The name must match exactly, since `os.getenv` looks up that string. The function then uses the `co` client to call `co.rerank` for its evaluation queries.